**Q: How many Fable models can I actually call right now, and which one should a fresh service start on?**

Three Claude Fable versions are served:

- `claude-fable-5-2` is Claude Fable 5.2.
- `claude-fable-5-1` is Claude Fable 5.1, the previous version.
- `claude-fable-5` is Claude Fable 5, the older version.

Start the new service on `claude-fable-5-2`, which is the one preferred for new work. It is also what the plain name "fable" resolves to, and it has a 1M context window and 128K max output. Existing code that names Fable 5.1 or Fable 5 still points at a served model. Keep in mind that `claude-fable-5` identifies Fable 5 specifically and is a different ID from Fable 5.2, so the `-2` suffix is needed to get the preferred version.